The Org reports CSV download in Claude Academy includes every row that matches the Learners table's search, course, and status filters, not only the page on screen. Active filters therefore narrow the file. If any are set and you want every row, click "Clear all" before downloading. The 30 days, 90 days, and All time buttons make no difference to what the download contains.